The seo-ai-visibility audit checklist in Anthropic's Small Business plugin looks beyond the website at four off-site sources. Google Business Profile should be claimed and complete, with correct hours and the right categories. Industry directories matter as trade-specific listings that both assistants and search read. Review platforms are judged on presence and recency, not just star count. Local citations should carry a name, address and phone that match the site exactly. The checklist says mismatched details across listings are one of the most common causes of a business being described wrong by both search and assistants.